Monday morning, a sales director faced unread messages in a dozen channels, several of them tagging him by name, and he had ten minutes before a call. He needed a view across everything, with the important items first. Slack's AI-Generated Recaps feature does this, according to Anthropic's customer case study on Slack, which lists it among the Slack features enhanced by Claude models. A recap prioritizes important messages and unread mentions, and it gives a concise overview of priority discussions across channels. The case study says this streamlines work. For the director, the two named priorities match his problem directly: the messages that matter most, and the places where colleagues mentioned him and he has not yet looked.